**How to plan a first agent: the topics in "Claude for Financial Services: Putting agents to work"**

Anthropic's on-demand webinar "Claude for Financial Services: Putting agents to work" walks through deploying an agent against common workflows, connected to the data and tools a team already relies on. Billed as a practitioner's session on Claude capabilities specifically for financial services, it also shows Claude taking on analyst- and operations-grade work. Its deployment topics can be arranged as a planning list in two parts.

**Part one: scope the agent to a specific role on the team.**

1. Choose the first workflow for the agent.
2. Connect the right tools and data.
3. Set the handoff, meaning the point where the agent hands work back to you.

**Part two: consider what it takes to stand the agent up in a financial services environment.** The webinar names four subjects under this heading:

- access
- controls
- oversight
- deployment patterns

On the last subject, the patterns presented are those that Anthropic says it has seen get a first agent into daily use fast. That claim rests on Anthropic's own observation.

The two parts address different levels of the same project. Scoping concerns one agent and one role: its starting workflow, its connections and its handoff point. Standing the agent up concerns the financial services environment in which the agent will run.